**Swapping adapters in the Vercel Chat SDK example**

In the Chat SDK quickstart for Claude Managed Agents (beta), found at `managed-agents/chat-sdk` in `anthropics/claude-quickstarts`, the adapter determines where the chat appears. As published, the application is a research analyst in a browser chat built with Vercel's Chat SDK. Swapping the Chat SDK adapter moves the same handler to Slack, Teams, Discord, or WhatsApp, so the handler is carried over while the chat destination changes.